**We gave Claude Tag write access to our skills repo weeks ago and it hasn't opened a single PR. Isn't it supposed to update its skills on its own?**

Nothing is necessarily broken. Claude Tag won't open pull requests to the skills repository unprompted. When it learns something that should stick, ask for the pull request in the channel:

```text
@Claude that worked. Open a PR to the skills repo so the Datadog skill includes that query pattern.
```

Here the skill is the set of instructions for using Datadog, and the request tells Claude what to add to it. You then review the pull request and merge, edit or close it.